A community theatre's PHP box office page should let Claude report how many seats remain for a show. The volunteer webmaster keeps the description of the lookup in one file and the code that performs it in another, and the two keep drifting apart.

The PHP SDK's tool runner (beta), which executes tools when Claude calls them, holds both in one object: `Anthropic\Lib\Tools\BetaRunnableTool`. Its constructor takes two named arguments. `definition` is an array of `name`, `description` and `input_schema`, and `input_schema` in turn contains `type`, `properties` and `required`. `run` is the closure that executes the tool.

```php
use Anthropic\Lib\Tools\BetaRunnableTool;

$seatsLeft = new BetaRunnableTool(
    definition: [
        'name' => 'seats_left',
        'description' => 'Count the remaining seats for a show.',
        'input_schema' => [
            'type' => 'object',
            'properties' => [
                'show' => ['type' => 'string', 'description' => 'Show title'],
            ],
            'required' => ['show'],
        ],
    ],
    run: fn (array $input): string => json_encode(['remaining' => 42]),
);
```

The closure reads Claude's arguments from `$input` and returns a string.